Get chat messages is the Claude Compliance API call for resolving a 404 on a generated file (`claude_gen_file_...`) or artifact version (`claude_artifact_version_...`). Use it on the chat the ID came from. If the chat's `deleted_at` is populated, or a `claude_chat_deleted` activity names the chat, the content is gone, so remove the ID from your queue. For a chat that isn't deleted, compare the ID with the `generated_files` and `artifacts` arrays on its messages. A file missing from those arrays might have been deleted on its own.